Day-to-day exchanges with AI are guided by two competencies: telling the AI clearly what is needed (Description) and assessing its response before acting on it (Discernment). In Claude Academy's AI Fluency for Builders course, which teaches the 4D Framework for AI Fluency, this pair is called the inner loop. Bigger decisions about when and how to use AI belong to a separate pair, the outer loop.